**Can the agent test its own OAuth vault credential before using it?**

I'd like a startup script in a `limited` cloud sandbox to ask the Claude API to validate an `mcp_oauth` vault credential. This is on the Claude Managed Agents beta. Will that work?

**Answer:** No, the Claude API rejects that request from a `limited` cloud sandbox. Validating a vault credential of type `mcp_oauth` returns a 400 whose message starts with:

```
Requests sent from a sandbox with restricted network access are not allowed to validate a credential.
```

Run the validation from outside the sandbox. Adding hostnames to `allowed_hosts` has no effect, because the Claude API produces the error. Don't switch the environment to `unrestricted` networking either, even if the message suggests it, since anything in the sandbox could then leave it.